**Restricting which MCP servers delegated agents can use**

Narrowing an agent's MCP reach in a multiagent Claude Managed Agents (beta) session starts with its definition: declare just the servers that agent needs. Inline agents escape this method, since they have no definition and use the servers of the agent that the session runs. Closing that gap means permitting only agents listed in `predefined_agents`, with at least one entry under `subagents` and at least one under `workflows`. In both settings of the `multiagent_20261001` type (not on Amazon Bedrock), set `inline_agents` to `{"type": "disabled"}`.